# The system prompt attribution block in Claude Code

At the front of its system prompt, Claude Code places a short attribution block. The block holds the client's name, the client's version, and a fingerprint derived from the conversation. When the block reaches `api.anthropic.com` unchanged and as the first system block, the endpoint removes it before processing, so first-party prompt caching is unaffected.

An LLM gateway sitting between Claude Code and `api.anthropic.com` can break this arrangement in two ways.

The first involves order. If the gateway inserts a system block of its own ahead of the attribution block, or moves an existing one there, the attribution block stays in the prompt. The model sees it, and it becomes part of the prompt cache key. The remedy is to forward the `system` array exactly as it was received, with the attribution block first.

The second involves merging. The endpoint regards a merged block that begins with the attribution header as attribution from start to finish, and it discards everything merged into that block, the rest of the system prompt included. The block therefore needs its own entry in the array, and `system` must not be converted into a single string.

Some gateways have to reshape system content. For those, set `CLAUDE_CODE_ATTRIBUTION_HEADER=0` so that the Claude Code CLI leaves the block out. Omit it at the client instead of stripping or relocating it in the gateway, because Anthropic and the cloud providers' Claude endpoints read the block for attribution. The variable serves gateway and third-party caching compatibility and is not a privacy control: on a direct connection, the Anthropic API receives the full request either way.